List Deployment Runs, the beta Managed Agents endpoint that returns the records of deployment runs, lives at a regional host on Claude Platform on AWS. The URL is `https://aws-external-anthropic.$AWS_REGION.api.aws/v1/deployment_runs`, where `$AWS_REGION` stands for the AWS region. It replaces `https://api.anthropic.com/v1/deployment_runs`, the address used on the Claude API. The path `/v1/deployment_runs` and the GET method are unchanged, and the request is signed with AWS SigV4 credentials.